**Q: We host a Claude Code plugin marketplace in git and set its `ref` to a commit id. Will the plugins from that same repository stay on that commit, or can they move?**

They stay on it, under specific conditions. Claude Code 2.1.359 (January 5, 2027) changed the handling of plugins that are listed with their marketplace's own git address. If the marketplace's `ref` is a commit id, those plugins began staying at that commit.

The exception is a plugin that names a `ref` or `sha` itself; such a plugin is not held to the marketplace's commit. Both conditions matter for the pinning: the plugin must be listed with the marketplace's own git address, and the marketplace's `ref` must be a commit id.